**First time handling SSE from the Claude Messages API. I see a fragment that ends mid-word, "Hello frien". Is that how text is supposed to arrive?**

Yes. Streamed text comes in fragments, each inside a `content_block_delta` event whose `delta` has the type `text_delta`. The fragment itself is in `delta.text`:

```json
{
  "type": "content_block_delta",
  "index": 0,
  "delta": { "type": "text_delta", "text": "Hello frien" }
}
```

A piece can stop partway through a word, as this one does, so join the `text` values in order to build the block's full text. Check `delta.type` before reading, because `content_block_delta` also carries other kinds of delta, such as `input_json_delta` for tool input and `thinking_delta` for thinking.